**Why to check diffs before committing Claude Code changes**

A confident answer from Claude Code is not always a correct one. For that reason, read through the diff of its edits ahead of every commit, and when the edits affect critical paths, confirm for yourself that they work. The working relationship resembles the one you would have with a capable but less experienced colleague whose output still gets reviewed: treat Claude Code as a sharp junior developer, not as an oracle.